**Giving an AI agent new expertise in a standard way**

Someone who wants an AI agent to pick up a new capability, or to work with expertise in a particular area, can add that knowledge and the related workflows through a common format. This format is open and is designed to be lightweight. Its name is Agent Skills, and each individual package of knowledge and workflow instructions written in it is called a skill.